**Citations: API and endpoint**

Citations, which link Claude's statements to passages in documents that the caller provides, are requested through the Messages API. The applicable endpoint is `/v1/messages`. This Python SDK call enables citations on a plain text document:

```python
client = anthropic.Anthropic()

response = client.messages.create(
    model="claude-opus-5-6",
    max_tokens=1024,
    messages=[
        {
            "role": "user",
            "content": [
                {
                    "type": "document",
                    "source": {
                        "type": "text",
                        "media_type": "text/plain",
                        "data": "The library opens at nine. It closes at six.",
                    },
                    "title": "Library Hours",
                    "citations": {"enabled": True},
                },
                {"type": "text", "text": "When does the library close?"},
            ],
        }
    ],
)
print(response)
```

The response contains multiple `text` blocks, and the blocks that make cited claims carry a `citations` list.